SEP-2575 (created 2025-06-18) describes the burden that stateful Model Context Protocol (MCP) places on server developers. They must implement logic that creates per-client session state, manages it, and eventually garbage-collects it, meaning it is cleaned up once no longer needed. According to the proposal, this logic is a common source of bugs and memory leaks, and it forms the server-side half of MCP's increased implementation complexity.